# Forum thread: keys are rotated, so why is an event stream still open?

**Question.** We run self-hosted Claude Managed Agents. After killing a compromised sandbox, I revoked and replaced the environment key that our polling worker uses. An event stream opened with the old key still seems to be connected. Did the revocation fail?

**Accepted answer.** Not necessarily. An event stream that a leaked key or a worker token opened can outlast the revocation and stay open until you restart the servers. Streams opened with a single sign-on token differ: they end one minute after the token expires.

Check one thing before restarting. A server that has no database is erased by a restart.

Two more items to confirm:

1. **The work item is force-stopped.** The work item is the session's entry in the environment's queue, and force-stopping it ends the worker's token for that session. As an administrator, with the Python SDK:

```python
client = Anthropic()

work = client.beta.environments.work.stop(
    "sesn_local_011CZkZAtmR3yMPDzynEDxu7",
    environment_id="env_local_01595EKxaaTTGwwY3kyXdtbs",
    force=True,
)
print(work.state)
```

Use your own session and environment IDs, and look for `stopped`.

2. **Every readable credential is covered.** The environment key is one example. Revoke and replace each credential that the sandbox could read. If that includes the server API key, keep in mind that code holding it can unpause agents.

**Follow-up from the asker.** The stop call gave me a `404`. We had deleted the session during cleanup.

**Reply.** That fits, because a deleted session gets a `404` error from this call.

**Another commenter.** We are on Kubernetes and had to use the procedure for a `Terminating` pod. Does credential replacement apply there?

**Reply.** It does. Revoking and replacing credentials is the final step of both the regular sandbox stop and the `Terminating`-pod procedure.